**Q: Two devs on my team disagree about whether our Claude API app is using message threads. How do we settle it?**

Use two checks, since reading the code can't decide it. A message thread lets calls after a conversation's first send only their new messages.

First, capture a request as it is sent and look for `thread`. An SDK helper or tool runner can add that field by itself, so it may be present even though nobody on the team wrote it.

Second, look at the byte size of a conversation's second request to confirm that the API accepted `thread`. A thread that is working leaves the earlier conversation out of that upload. Do this before any timing work.